**What can `doctor` not see?**

*Experienced with Kubernetes, new to Claude Enterprise MCP tunnels. A new Helm pod is `Running`, never Ready, and `doctor` is green across the board. Blind spots?*

There are two. The tunnel client's `doctor` command passes when the tunnel is at capacity, and it also passes when the log shows `exceeds limit 100`. Check for both whenever every check succeeds but the client still doesn't connect.

A tunnel client refused at the capacity limit waits and repeats `relay authenticated`. Read its log without `--since` and search for `relay reports this tunnel at capacity`, a line that appears only in roughly the first minute of the wait.

For any new pod that is `Running` and not Ready, investigate both the client's connection and the tunnel's capacity.